# Worked example: finding the tag that failed in a three-tag request

A developer uses the Claude Admin API's project tags feature (beta) to label a project so that reports show its usage under those values. One request sets three tags: `team` to `search`, `cost_center` to `cc-100`, and `stage` to `pilot`. The API answers `400` with `unknown_tag_key` in `error.details.error_code`.

The code says that some name in `tags` isn't one of the organization's tag keys, but it doesn't say which. The developer sends the tags one at a time.

1. **`team`** is accepted. That request takes effect, so the project now has this tag.
2. **`cost_center`** returns `unknown_tag_key`. Listing the tag keys shows that `key` is `cost-center`. With the exact name, the request succeeds.
3. **`stage`** returns `400` with `tag_value_archived`. This key takes any value, but `pilot` is archived on the list that the key keeps, so the developer uses another value.

Between these steps the project carried only some of its tags, which is a side effect of isolating the error this way.

Two other `400` codes would have led elsewhere. `invalid_tag_value` would have meant that the value broke one of the rules for values and needed replacing with one that follows them. `tag_key_archived` would have meant that the key itself was archived.

Right afterward, a report still shows no value for `stage`. The change is recent, so the developer checks again later. If the gap remains, the causes to check are usage that came before the tag, usage that has no project, and a project that was upgraded.